An organization on the Claude API can have a Workspace Policy, which an organization admin views and edits in the Console. When a request to the Workspaces API goes against that policy, the response carries HTTP status 400 and a message naming the rule that the request broke. Code that needs to recognize this case, and tell it apart from the other Workspaces errors that also use status 400, looks for the error code `workspace_policy_violation`.